A cost accountant has to defend prices to management and asks how she can be sure that an automated quoting run follows the detailed rules for each stage instead of a loose recollection of them.

In Anthropic's Claude for Manufacturing plugin, the `rfq-to-quote` skill, which runs a customer inquiry through to a quote, tells Claude to load each member skill's SKILL.md (its instruction file) before that member's steps:

- `../customer-inquiry-intake/SKILL.md` for steps 1 to 5, and for step 2 when customer answers bring the chain back
- `../data-consolidate/SKILL.md` for step 6, which covers routings, actuals and the backflush check
- `../quote-build/SKILL.md` for steps 9 to 11

The skill gives its reason directly: a chain that prices from memory of its members drops the rules that make the price defensible, namely the hours ladder, the default variance threshold and the outbound check.